**Replacing lost or rotated test CA files in sandbox-runtime**

If `ca.crt` and `ca.key` in `test/fixtures/tls-terminate/` of anthropics/sandbox-runtime go missing or have to be rotated, the directory's README directs maintainers to rerun the command that first created them:

```sh
openssl req -x509 -newkey rsa:2048 -nodes -sha256 \
  -keyout ca.key -out ca.crt -days 36500 \
  -subj '/CN=srt-test-ca DO NOT TRUST/O=sandbox-runtime test fixture' \
  -addext 'basicConstraints=critical,CA:TRUE' \
  -addext 'keyUsage=critical,keyCertSign,cRLSign' \
  -addext 'subjectKeyIdentifier=hash'
```

It uses `rsa:2048`, `-sha256` and `-days 36500`, puts "DO NOT TRUST" in the subject, and sets three extensions. The output is the tlsTerminate test fixture CA, a certificate authority that exists for tests only and must never be trusted.